`workflows: null` resets dynamic workflows to their default in a Claude Managed Agents (beta) `agents.update()`, and that default is enabled. The rule is general for a merge into a stored `multiagent_20261001` block: a key sent as `null` goes back to its default, along with every key inside it. The following update therefore leaves workflows on:

```json
{
  "multiagent": {
    "type": "multiagent_20261001",
    "workflows": null
  }
}
```

Switching the feature off takes `workflows: {"type": "disabled"}`.